**`pollIntervalMs` and older tasks in the cloud**

`pollIntervalMs` is the gap in milliseconds that a Model Context Protocol (MCP) server asks for between status checks on a task, but it is not a guarantee in Claude Code cloud sessions and claude.ai chats. In those settings, checks can arrive less often than the field requests. Server authors should plan for polling that slows as the task ages: to every 10 seconds once the task is a minute old, and to every 30 seconds after 10 minutes.